**Q: Our Atlassian connector gets called "Atlassian MCP server" in one place and "mcp-atlassian" in another. Will I have to write my own cleanup code for those names when I pull connector usage?**

Not for those two. The Claude API's beta Get Connector Usage endpoint (`GET /v1/organizations/analytics/connectors`, for Claude Enterprise organizations with a `read:analytics` API key) normalizes connector names from their various sources. "Atlassian MCP server" and "mcp-atlassian" both appear as "atlassian" in the results.

One exception is worth handling. Some rows carry an opaque connector id in `connector_name` instead of a readable name, with the resolved name in `connector_display_name` when it is available, and the same connector's claude.ai usage can appear under a separate row with a readable name.